A freelance developer keeps hearing that serious programmers use AI only inside their editor. She prefers pasting files into a chat window and wonders if any professional works that way by choice.

Nicole Hedley, co-founder of the AI-native software development company Headstart, does. Anthropic's case study on Headstart reports that she has access to AI-integrated code editors and still consistently chooses Claude's native interface. "I find it so much easier and faster to use through the Claude UX than through a code editor," she said, where UX means user experience. She also said, "I much prefer Anthropic's UX. I think it's great."

Three things make Claude her go-to tool, according to the case study: the ability to work with individual files, easy copy-paste, and Claude's responsiveness. This is Hedley's stated preference for her own work.